**Worked example: mapping planned API calls to classic Zoom scopes**

A developer is planning an internal tool with the Zoom plugin for Claude (`partner-built/zoom-plugin` in Anthropic's knowledge-work-plugins repository). The tool has three jobs, and each one must be matched to an OAuth scope, the named permission that a Zoom app asks for. The plugin's classic OAuth scopes reference supplies the mapping.

*Job one: review what Zoom Virtual Agent (ZVA) has handled.* The tool will call Get ZVA engagements and Get ZVA transcripts. Both are associated with `zva_report:read`, the scope for viewing ZVA engagements. Get ZVA Surveys, Get ZVA query details and Get ZVA variable details are listed under the same scope, so adding survey results later points to no new scope name.

*Job two: revise knowledge base articles after the review.* Here the tool calls Update article, and occasionally Create article or Delete article. The reference places all three under `zva:write:km_kbs`, together with Create sync request, and describes that scope as "View and manage your knowledge bases and articles".

*Job three: display workforce management information.* Under its workforce_management category, the reference gives `workforce_management:read:admin` with the description "View workforce management information". The associated API list for this entry names no workforce endpoints. It holds items such as "Next Migrate scopes" and links to GitHub, the Developer Forum and the API Terms of Use, so the developer matches this job by the scope's description alone.

The resulting scope list has three entries:

```
zva_report:read
zva:write:km_kbs
workforce_management:read:admin
```

Of the three, only `zva:write:km_kbs` is described as managing data. The other two are described as view scopes.